Only one or two upgrades get pitched at the end of a Claude Managed Agent build, each described by what it does for the founder, what it takes and how small the change is. They are chosen from the v1/v2 plan for their value to that particular use case. Usual contenders include Slack or email delivery through an `always_ask`-gated connector, a memory store when runs repeat themselves, turning a mocked connector into a real one, and a generated interface. The `wrap-up` skill in anthropics/launch-your-agent calls this step "Here's what's next".